**Console links in the launch-your-agent skill**

launch-your-agent is a Claude Code skill, published in Anthropic's GitHub repository anthropics/launch-your-agent, that helps a technical founder build an agent on Claude Managed Agents (CMA). Its API reference file, `cma-api.md`, tells Claude to paste links to the Console, the web interface at platform.claude.com, proactively whenever something is ready to review. The link should open the specific object that just became reviewable and not only the list page.

The reference attaches a different level of confidence to each link.

An agent's page is marked as confirmed in use:

```
https://platform.claude.com/workspaces/<workspace>/agents/<AGENT_ID>
```

The deployments list, which also holds a cron builder, is marked as documented:

```
https://platform.claude.com/workspaces/<workspace>/deployments
```

Two further links are given as following the same pattern, and the reference says to confirm each one on first click. A created deployment is at `…/deployments/<DEPLOYMENT_ID>`, and a session is at `…/workspaces/<workspace>/sessions/<SESSION_ID>`. If the session link returns a 404, the fallback is the sessions list.

Every link needs a value for the `<workspace>` segment. Claude is told to write `default` until the workspace is known, which resolves when the API key lives in the default workspace. When the key lives elsewhere, Claude adds a one-time note to switch workspaces with the picker, since Settings → API Keys shows which workspace a key belongs to. As soon as the founder pastes any Console URL, Claude lifts the workspace ID out of it and uses that ID in every link afterward.